**Interleaving means an unlimited thinking budget, right?**

*I gathered that `max_tokens` stops limiting the budget once interleaving is in effect, so I planned to put in an enormous number and forget about it.*

A ceiling remains. When you send the interleaved thinking beta (`interleaved-thinking-2025-05-14`) with extended thinking on the Claude API, `budget_tokens` can't be larger than the context window of the model you call. An oversized value returns a 400 `invalid_request_error`:

```text
`thinking.budget_tokens` should not exceed maximum possible tokens in the context window.
```

Lower the budget to the context window size or less, and note that a value equal to the window is within the limit. Raising `max_tokens` is the remedy for a different error; for this one, the budget has to come down.